**The supervisor's terminal host processes**

The supervisor, the process behind Claude Code background sessions in agent view (research preview), runs each session's terminal in a host process of its own. If a host process dies or stops responding, Claude Code displays the reason and offers a restart. The conversation is saved in both cases, and restarting resumes it. One kind of row is excluded: a row running a shell command is never restarted, whether from `Enter` or from `claude attach`, because a restart would run the command again.